The built-in browser of Claude Desktop on third-party (3P) relies on a person approving a site. After a person approves one, that person can work with Claude on the site's pages as they appear to them, and this includes pages behind their sign-in. Anthropic's changelog described this behavior on Sep 17, 2026. Third-party (3P) denotes Claude Desktop sending model inference through a provider the organization configures.